Forms that an MCP (Model Context Protocol) server requests through `elicitation/create` are flat. Under the 2026-07-28 specification, every field sits at the top level, so a server cannot nest one group of properties inside another. The form is declared as an object (`type: "object"`) whose `properties` each hold a `PrimitiveSchemaDefinition`, meaning a string, number, boolean or enum schema. A `required` list of field names and a `$schema` string may be added but are optional. This restricted subset of JSON Schema goes in the `requestedSchema` field of the form-mode parameters, which are meant for non-sensitive information.